`/tasks` in Claude Code shows which artifacts your session is watching for comments. An artifact is a live web page that a session publishes to claude.ai, and Claude Code v2.1.228 or later watches it for comments after publishing.

```text
/tasks
```

Watches that Claude Code started on its own are grouped under a row called **System tasks**. Press `Enter` on that row to list them.